Under Workload Identity Federation, a workload calling the Claude API starts by presenting a JSON Web Token (JWT) signed by its own identity provider. Anthropic checks that JWT against trust rules the organization has configured in the Claude Console. When the check passes, Anthropic returns a short-lived Anthropic access token bound to one of the organization's service accounts, which are named non-human identities. No static secret takes part in this flow, so there is none to mint, store in CI, rotate, or leak.